**Q: Apart from the meeting, webinar and room listings, what other numbers can I pull from Zoom's dashboard endpoints?**

The Accounts reference in the Zoom plugin for Claude lists seven more `GET` operations under the Dashboards tag of the Zoom Accounts API. Chat metrics come from `/metrics/chat`. Zoom meetings client feedback is listed at `/metrics/client/feedback` and fetched by ID at `/metrics/client/feedback/{feedbackId}`. Client meeting satisfaction is listed at `/metrics/client/satisfaction`. The client versions are listed at `/metrics/client_versions`, a path written with an underscore instead of a slash after `client`. CRC port usage is at `/metrics/crc`, and meeting quality scores are at `/metrics/quality`. Each path is appended to the base URL `https://api.zoom.us/v2`.